**Multiple terminal clients in Claude Code's VSCode support**

VSCode support for multiple terminal clients was a Claude Code feature that shipped and was withdrawn one version later. Version 2.0.60 added it, allowing several terminal clients to connect to the IDE server simultaneously. Version 2.0.61 reverted it, and the Claude Code changelog gives responsiveness issues as the reason. The revert was the only change listed for 2.0.61.